**Why did MCP tunnels `setup renew-cert` issue a new certificate when mine still had months left? I thought it only renewed near expiry.**

That is the default behavior. In MCP tunnels on Claude Platform (research preview), the `--renew-before` flag of `setup renew-cert` defaults to `0`, which means the command always renews, whatever validity the server certificate has left.

To make renewal conditional, give the flag a duration. The command then skips renewal if the existing certificate has more than that duration remaining. For example, this Docker Compose call leaves the certificate alone while more than 240 hours (10 days) remain:

```bash
docker compose run --rm setup renew-cert --output=dir:/path --renew-before=240h
```